**Am I right that the MSCI Connector for Claude has separate tools for index methodology, apart from the data tools?**

That's correct. The MSCI Connector, listed in the Claude marketplace, has three tools named for index methodology:

- `list_index_methodologies`
- `search_index_methodology`
- `search_index_methodology_stack`

The spelling differs between them: the list tool uses the plural "methodologies," while the two search tools use the singular "methodology." These three are distinct from the connector's index data tools, such as `fetch_index_data` and `fetch_index_timeseries`. Together, the three methodology tools and six index data tools account for nine of the 24 tools that the MSCI Connector lists.